Some work needs a single answer, and other work needs a conversation that can be resumed later. Anthropic's claude-cookbooks repository covers both cases when the Claude Agent SDK research agent runs on a local machine. A serverless run that exits after one prompt is called ephemeral mode, while a run with a server and persisted sessions is called hybrid mode. These are the two paths of the hosting tier named Tier 1, Local Docker.